A `transparency_log_inclusion_proof` object is the response of `GET /v1/compliance/transparency_log/inclusion` for the Access Transparency log (beta, Compliance API). It has four fields. `type` is always `transparency_log_inclusion_proof`. `leaf_index` is the event's log position, echoed from the request. `hashes` is an array of base64 sibling hashes forming the audit path, ordered from the leaf up to the root. `checkpoint` is the latest signed checkpoint, which carries the tree size and is the one the proof verifies against.